An administrator who wants to count the model calls in a Claude for M365 user turn, on a Claude Enterprise or direct-provider deployment with its own OpenTelemetry collector, has three cases to keep apart. A call that belongs to the main conversation is traced as a `CLIENT` span under the turn's root span, `agent.query`, and that span is named `agent.stream`. A request that a tool makes by itself is traced under a different name, `agent.subagent_stream`. Some requests leave no span at all; checking a memory before saving it is one example. Counting `agent.stream` spans therefore gives main-conversation calls only.